# Postmortem: screenshots captured by the wrong handler

**Context.** Our QA application uses the Claude Messages API with two client toolsets, `computer_toolset_20260801` and `browser_toolset_20260801`. A client toolset is one `tools` entry that stands for several Anthropic-defined member tools, which our code executes. The API permits declaring these two together.

**Symptom.** Calls meant for the browser were served by the desktop handler.

**Cause.** Our router looked only at `name`. Both toolsets have a member called `screenshot`, and a custom tool could carry a member's name as well. A member call is a `tool_use` block with the member in `name`, either `computer` or `browser` in `toolset_name`, and the member's parameters in `input`, which has no `action` field.

**Fix.** The Python router now keys on the pair:

```python
HANDLERS = {
    ("computer", "screenshot"): desktop_screenshot,
    ("browser", "screenshot"): browser_screenshot,
}

def find_handler(block):
    return HANDLERS.get((block.get("toolset_name"), block["name"]))
```

**Related corrections**

- We had been running a turn's calls in parallel. Several member calls in one turn make up a batch action, so they now run in order.
- Our result builder now echoes `toolset_name` on member results and on nothing else.
- A member disabled in `configs` is removed from the tools Claude receives. Should a call name it anyway, we send back an error `tool_result`.

**Rejected idea.** Someone proposed a custom wrapper tool named `browser`. Beside `browser_toolset_20260801` that name triggers an `invalid_request_error`, as does `computer` beside `computer_toolset_20260801` or a second entry of either toolset.